**Q: I'm writing an allowlist of Claude model IDs for structured outputs, and my validation pattern assumes no date suffixes. Will that miss anything?**

It would miss two. Among the models that support structured outputs (the stable Claude Platform feature that makes Claude's response follow a JSON schema sent with the request), two are listed under dated IDs:

- `claude-haiku-4-5-20251001`
- `claude-opus-4-5-20251101`

The suffixes are easy to confuse. The Haiku ID ends in `20251001`, and the Opus ID ends in `20251101`. Every other supported ID, such as `claude-opus-4-6`, `claude-sonnet-4-6`, or `claude-haiku-5-5`, has no date at the end. Add those two strings to your allowlist exactly as written, and loosen the pattern so it accepts them.